`extra_headers`, together with `extra_query` and `extra_body`, forms the set of request options that the Anthropic Python SDK provides for explicitly sending an extra parameter. Any of them overrides a documented parameter of the same name, so for security reasons they should receive trusted input data only. The call below replaces a default header, which might cause incorrect types and other unexpected or undefined SDK behavior.

```python
client.messages.with_raw_response.create(
    max_tokens=1024,
    messages=[{"role": "user", "content": "Hello, Claude"}],
    model="claude-opus-5-6",
    extra_headers={"anthropic-version": "My-Custom-Value"},
)
```